add-listing-videos is one of the skills in Bulk Photo & Video Upload for Etsy, a plugin in the Claude marketplace. It adds a video to an Etsy listing, taking the file either from the computer or from a link, or it swaps the video already on the listing. The skill is meant for a seller who wants to upload, replace or remove a listing video, or who asks what video Etsy accepts.